**Q: Fields of the general tool use block in the beta Messages API? And what's `toolset_name` for?**

`BetaToolUseBlock` in the Claude beta Messages API has `type: "tool_use"`, a string `id`, an `input` map and a `name` of at least 1 character. Two further fields are optional. `caller` is a `BetaDirectCaller`, `BetaServerToolCaller` or `BetaServerToolCaller20260120`, which identify the party that invoked the call. `toolset_name` is a string or null, and for a tool_use by a toolset member it gives the toolset family. Its value is 1 to 64 characters long and matches `^[a-zA-Z0-9_-]+$`, which permits letters, digits, underscores and hyphens. The dedicated browser and computer blocks use the family names `"browser"` and `"computer"` in this field.